**Deciding who controls values that downstream services receive**

When a self-hosted Claude Managed Agents server passes session metadata to other services, through request headers or agent tokens, whoever sets the forwarded keys picks values that those services might depend on. One non-admin role allows any value for them, and that role is `developer`, so grant it only to people you trust with that choice. Everyone else should hold `user`, for whom setting a forwarded key fails with `403`.